For organizations on Claude's Enterprise plan that want Claude to leave alone files and email carrying certain Microsoft Purview labels, Anthropic released a setting to general availability and recorded the release in the Claude changelog. That setting is called sensitivity label blocking. Enterprise is the account type named in the announcement, which describes the feature as best-effort.